Staff at a regional publishing house use Claude through a Claude Enterprise organization. Their systems administrator is tightening the policy on the company's AWS KMS key and expects to collect a separate identifier for editorial, design and sales.

No such list is needed. The identifier in question is the compartment ID, which an AWS KMS key policy names to allow use of a customer-managed encryption key (CMEK), and a Claude Enterprise organization has one compartment ID. It is copied from claude.ai:

1. Under **Organization settings**, open the Data and privacy page at https://claude.ai/admin-settings/data-privacy-controls.
2. Find the key in the **Encryption keys** section.
3. Copy the compartment ID from the key.

That value fills the `<COMPARTMENT_UUID>` placeholder for `kms:EncryptionContext:anthropic:compartment_uuid` in the `AllowAnthropicCMEKCrypto` statement. If the key already protects data, the policy needs one more statement as well.